**Q: Something's running in one of my Claude API beta environments and I want it shut down. What do I call?**

Call Stop Work, which stops a single work item in an environment:

```
POST /v1/environments/{environment_id}/work/{work_id}/stop
```

The path needs two identifiers: `{environment_id}` for the environment and `{work_id}` for the work item inside it. According to the Claude API beta reference, the request initiates a shutdown that is either graceful or forced. If you don't know which work item to target, `GET /v1/environments/{environment_id}/work` lists the work items in that environment. The stop call itself uses POST, and its path ends in `/stop`.